From the terminal, a teacher-turned-developer uses `ant`, the command-line tool, to try prompts for a flashcard maker. Her shell profile already exports `GOOGLE_CLOUD_PROJECT`, so she expected the calls to go through Google Cloud. They don't.

That variable doesn't switch the CLI over. `ant` uses Claude Models on Google Cloud (Anthropic managed) once the project, the workspace ID or the location is set. `GOOGLE_CLOUD_PROJECT` alone, the base URL alone, or the two together won't trigger it.

The settings are available as four flags:

- `--google-cloud-project` for the project ID
- `--google-cloud-workspace-id` for the workspace ID
- `--google-cloud-location` for the location, which should stay `global`
- `--google-cloud-base-url` for the base URL

She can pass the first two, or export `ANTHROPIC_GOOGLE_CLOUD_PROJECT` and `ANTHROPIC_GOOGLE_CLOUD_WORKSPACE_ID`. The CLI should be the latest version, because a version without support for this offering ignores the `ANTHROPIC_GOOGLE_CLOUD_*` variables.